Starting on a new repository, Marcus wants to write down project instructions for Claude but can't remember where the file goes. His habit is to quit, search his disk and create files by hand.

The `/memory` command in Claude Code saves him the search. It lists the locations of CLAUDE.md, CLAUDE.local.md and other memory files across user and project scopes. User and project CLAUDE.md entries show up even when those files don't exist yet. Selecting an entry opens the file in his editor, and selecting a missing one creates it first. The same command also toggles auto memory, the notes Claude writes for itself, on or off, and opens what Claude has saved. Marcus types `/memory`, picks the project CLAUDE.md entry and begins writing.